**Comparing costs and checking profiles through the Salesforce REST API**

Budgeted and actual spending can be compared through `BudgetedCost` and `ActualCost`, which sit with `StartDate`, `EndDate`, `Status`, `Type`, `Name` and `IsActive` on the `Campaign` object type. A profile or role ID is found in `ProfileId` or `UserRoleId`, next to `Username`, `Alias`, `Email`, `Name` and `IsActive`, on the `User` object type. Anthropic's salesforce plugin lists both sets in its salesforce-api skill reference, in the anthropics/claude-tag-plugins repository.